**Q: Two quick ones on Claude in Microsoft Foundry: can I get the million-token context, and can I poke at it from a terminal without writing an app?**

Yes to both. The 1M-token context window is one of the features available on Claude in Microsoft Foundry.

For terminal testing you have two routes: send direct HTTP requests with a tool such as cURL, or use the `ant` CLI. When you move on to application code, Anthropic's client SDKs support Foundry through a platform-specific package or client class, depending on the language. That gives you three ways to make API calls in total: a client SDK, direct HTTP requests, or the `ant` CLI. An SDK is not required to get started.